Once the S&P Global Plugin is installed in Claude Cowork, its skills activate automatically when they are relevant, so the user only describes the need in natural language. A skill can also be invoked explicitly: typing / in the chat shows the available commands. Clicking Customize while viewing the installed plugin lets a firm adapt it to its own workflows, templates or terminology.